**Quick check: the csharp-lsp plugin for Claude Code is for `.cs` files, right?**

Yes. The README for csharp-lsp, Anthropic's C# language server plugin in the claude-plugins-official repository, has a Supported Extensions heading with a single entry: `.cs`. Files with that extension are the ones the plugin supports when it provides code intelligence and diagnostics for C# in Claude Code. The README also has you install the csharp-ls language server, and it lists .NET SDK 6.0 or later as a requirement.